Lena uses Claude Code with her personal Claude Pro subscription. A client adds her to its Claude Console organization for a short project, and she logs in with that account without creating an API key. Afterwards she notices that her personal login is gone.

That is the expected effect of the keyless Console sign-in, the **Sign in with your Console account** route in Claude Code v2.1.242 or later. It signs the user out of any claude.ai login stored on the machine.

When the project ends, Lena undoes it at the Claude Code prompt:

```
/logout
```

This removes and revokes the credential that the keyless sign-in wrote. Logging out also resets the first-launch setup state, so the next time she runs `claude` it walks her through login and setup again, and she logs in with her claude.ai account.